**Keep, change or refuse settings from a Claude Code mod**

Decide first what your mod should do when settings are read, because each outcome maps to one return from its `settings.read` event handler. Refusing the request calls for an object of the form `{ deny: reason }`. Supplying different settings calls for `{ value }`. Doing nothing to them means handing back whatever `next(e)`, the call to the following handler, resolved to, without editing it. This JavaScript hook shows a refusal:

```javascript
on('settings.read', async () => {
  return { deny: 'Settings reads are turned off by this mod.' }
})
```